A product manager spots the topic of her team's proposal among the published Model Context Protocol (MCP) priorities and drafts an announcement telling customers the capability will arrive in the next specification. An engineer asks her to hold it back.

The engineer is right. The document she found is the MCP roadmap. During release planning, the Core Maintainers publish priorities for the next six to twelve months there, along with dependencies across working groups and SDKs. A proposal that aligns with the roadmap receives review priority, which helps it get onto a review agenda ahead of others.

A place on the roadmap does not guarantee that a proposal is accepted, and it does not guarantee inclusion in any particular release. She can accurately say that the topic is a roadmap priority, but she can't promise a release for it on that basis.